To learn whether Claude's reasoning in recent turns survived a summary, look at the first request made after the summarized messages were swapped for the compaction block. That request sends the kept thinking back, and a model with preserved thinking, for example Claude Fable 5.1, checks it against the conversation then. A successful summary proves nothing about this, since the response to the compaction request itself is silent on whether kept thinking holds. Compaction is a beta feature of the Claude API, enabled by `compact-2026-09-04`.